**Q: I wrote the HTML for my MCP App's dice view as a string. How do I get my JavaScript MCP server to serve it?**

Register it as a resource with `registerAppResource` from the MCP Apps SDK (`@modelcontextprotocol/ext-apps/server`, 1.x line). An MCP App is interactive UI that your server renders inside a Claude conversation. In the MCP Apps quickstart's `server.mjs`, the call sits inside `buildServer()`, just before `return server;`. It takes five arguments: the server, a resource name, the `ui://` URI, a metadata object with a description, and an async callback that returns the contents. Here `DICE_UI` is `'ui://quickstart/dice'` and `DICE_HTML` is your HTML string.

```js
  registerAppResource(server, 'Dice view', DICE_UI, { description: 'Interactive view for roll_dice' }, async () => ({
    contents: [{
      uri: DICE_UI,
      mimeType: RESOURCE_MIME_TYPE,
      text: DICE_HTML,
      _meta: { ui: { csp: { resourceDomains: ['https://unpkg.com'] } } },
    }],
  }));
  return server;
```